**I'm writing a mod for Claude Code that listens to `ui.offer` for toasts, and it has started firing at other times. What else triggers it, and how do I filter?**

Claude Code 2.1.348 widened `ui.offer` for mods. It now also fires before a prompt suggestion is generated, and the purpose is to let a mod decline the suggestion. If your mod cares only about toasts, match on the place:

```
place: "toast"
```

With that match, the mod hears only toasts and not the firings that come before prompt suggestions. A mod that wants to decline suggestions needs to hear those new firings.